**Our project pins an older, pre-1.0 `anthropic-ai/sdk`. I pasted in `BetaManagedAgentsAutoPolicy::with()` from Anthropic's Managed Agents example and it doesn't work for me. What am I missing?**

The SDK version is the first thing to check. Anthropic's PHP examples for Claude Managed Agents are written for PHP SDK 1.0.0 and later, where these typed objects are built without a `type:` argument:

```php
use Anthropic\Beta\Agents\BetaManagedAgentsAutoPolicy;
use Anthropic\Beta\Agents\BetaManagedAgentsWebFetchToolConfigParams;

$policy = BetaManagedAgentsAutoPolicy::with();
$fetch = BetaManagedAgentsWebFetchToolConfigParams::with(enabled: false);
```

Versions earlier than 1.0.0 require `type:` on most `::with()` calls, so code in the shorter form doesn't match what they expect. Move the project to 1.0.0 or newer to use the examples as written; staying on the old release means supplying `type:` wherever it is required.